So that a user can approve proposed rollup rules by number, each proposal gets its own row in a numbered markdown table shown in chat. Nine columns describe it: #, Rule Name, Wallet (id), Asset / Platform, Direction, Filter, Volume (sub-tx / tx), Interval and Validated Impact. Priority follows sub-transaction count, with LOW below 200, MEDIUM from 200 to 1000 and HIGH above 1000. These are Claude's instructions in Step 3b of tres-rollup-rules, the skill in the TRES Finance plugin for Claude Code that proposes rules collapsing repetitive sub-transactions into one daily or monthly entry.